**Claude apps gateway keeps no telemetry**

Claude apps gateway forwards the OpenTelemetry (OTLP) traffic of Claude Code clients to the destinations named in `telemetry.forward_to`, and it neither buffers, aggregates, nor stores that data. The final location of the telemetry is therefore decided entirely by the exporter configuration of the receiving collector. On AWS, for instance, an AWS Distro for OpenTelemetry (ADOT) collector can export to Amazon CloudWatch, Amazon Managed Service for Prometheus, or any OTLP backend.